**Remove Slack Channel in the Claude Tag API**

Remove Slack Channel is an endpoint of the Claude Tag API, which is in beta for Claude Enterprise organizations. It deletes a channel's data from Claude Tag, including the channel's settings, sessions, and memory. The effect matches the removal that an organization owner performs in claude.ai. Slack itself is untouched: the endpoint doesn't delete, archive, or change the Slack channel or any message in it.